**Q: Why does the Claude API make me send an extra header for some features? I ran into this while trying task budgets.**

Those are beta headers. A beta header gives you access to experimental features and new model capabilities before they become part of the standard Claude API. Task budgets, which tell Claude how many tokens it has for a full agentic loop as an advisory target, are in beta on select models, and their required header is `task-budgets-2026-03-13`. With the Anthropic Python SDK, list it in `betas`, as in this Messages API request to Claude Opus 5.6:

```python
client = anthropic.Anthropic()

with client.beta.messages.stream(
    model="claude-opus-5-6",
    max_tokens=128000,
    betas=["task-budgets-2026-03-13"],
    output_config={"task_budget": {"type": "tokens", "total": 50000}},
    messages=[{"role": "user", "content": "Outline a database migration plan."}],
) as stream:
    response = stream.get_final_message()
```